Each time a Claude apps gateway starts, its operational log gets one `WARNING` line telling the operator to keep the gateway off the public internet. The reminder doesn't depend on the network setup, so a gateway on a private address writes it too. An operator who wants it gone has to accept a quieter operational log, one from which only `ERROR` lines reach the collector. The way to do that is to set the log level in the gateway's environment:

```bash
CLAUDE_GATEWAY_LOG_LEVEL=error
```